**`budget` on a Claude Managed Agents deployment**

`budget` on a deployment in Claude Managed Agents (beta) is copied onto each session that the deployment fires. Its amount is an integer string in cents, so `"500"` is $5. It differs from a session's own budget, which can never be added after creation: a deployment's budget can be added where none exists and re-added after being cleared.

```json
{
  "budget": {
    "type": "limit",
    "max_list_cost": { "amount": "500", "currency": "USD" }
  }
}
```